**`messages` when redeeming an `available_on_other_model` token**

An `available_on_other_model` token, found in `stop_details.resumption` on a refusal from the beta Claude Messages API, supports two kinds of retry on a fallback model. The `messages` array decides which one happens. If `messages` ends in all of the complete blocks of the refused turn, the fallback model continues that turn. If none of those blocks are sent, the turn starts again. Both forms set `model` to a permitted fallback target, omit `fallbacks`, send `resumption` as `{"type": "enabled", "token": "..."}`, and must arrive within 5 minutes of the refusal.